**I'm porting Anthropic's `resized_size()` image function from Python. What exactly is its test for whether an image is small enough for Claude?**

`resized_size()` computes the size Claude resizes an image to, and its inner test has three conditions that must all hold:

```python
def fits(w: int, h: int) -> bool:
    return (
        math.ceil(w / 28) * 28 <= max_edge
        and math.ceil(h / 28) * 28 <= max_edge
        and count_image_tokens(w, h) <= max_tokens
    )
```

Each side is rounded up to a multiple of 28 before it is compared with the edge limit, `max_edge`. `count_image_tokens(w, h)` returns `math.ceil(w / 28) * math.ceil(h / 28)`, one visual token per 28×28-pixel patch.

Take a 1560×1560 image. Each side rounds to 1568, and it costs 3136 tokens. It fails on the standard tier (1568 pixels, 1568 tokens) and fits high-resolution-tier models such as claude-fable-5 (2576 pixels, 4784 tokens).